**Standard ways to mix cheap and top-tier Claude models?**

There are two common patterns on Claude Platform:

* **Executor and advisor:** the executor model escalates hard decisions to an advisor model.
* **Orchestrator and workers:** the orchestrator model delegates bulk work to lower-cost worker models.

Both are multimodel strategies, meaning that a lower-cost model is paired with a frontier model. They also share a goal, which is to have most tokens billed at the lower-cost model's rate. Anthropic's guide "Optimizing for cost and intelligence" describes the two strategies and includes measured examples and implementation options for building them.